A fraud-review agent that stops for a human on risky cases, using the `requires_action` gate, is the end-to-end example for giving a Claude Managed Agents agent a real database. The agent writes its decisions and an append-only audit trail to the same MongoDB Atlas cluster; for CI the gate can auto-resolve, and for production there is a webhook handoff. Atlas can be connected in three ways (host-side custom tool, self-hosted sandbox, self-hosted MCP) and queried in four (vector, full-text, RRF hybrid, `$graphLookup`). All of this is in `CMA_with_mongodb_atlas.ipynb` in anthropics/claude-cookbooks.